`files.delete` authorizes `DELETE /v1/files/{file_id}` on Claude Models on Google Cloud (Anthropic managed), and `files.create` authorizes `POST /v1/files`. Neither IAM permission is read-only, so neither is part of `roles/claude.viewer`, which is limited to `get` and `list` permissions. The predefined roles that hold them are `roles/claude.user` (Claude User) and `roles/claude.admin` (Claude Admin).